**Worked example: an undecided item nears its deadline**

Suppose a non-lawyer runs `/regulatory-legal:comments`, a skill of the regulatory-legal plugin in Anthropic's claude-for-legal repository that tracks comment periods on NPRMs (notices of proposed rulemaking). The "Comment Period Tracker" appears, and one item sits in the group for deadlines in under 14 days, laid out like this:

```markdown
| ID | Regulation | Deadline | Days left | Decision | Owner |
|---|---|---|---|---|---|
| CMT-001 | [name] | [date] | [N] | Undecided | [owner] |
```

Below it come the same table for open items with more than 14 days left and a list of recently decided items with their rationale. The footer gives the total open and the count undecided with a deadline under 30 days.

An item still "undecided" 14 days before its deadline draws a reminder. If CMT-001 stays that way, another reminder comes 3 days before the deadline with elevated urgency.

The user moves to log "filing" and is asked whether an attorney has reviewed it. The answer is no, so the skill offers a brief to take to one. The brief identifies the regulator, docket and deadline, says what the proposed comment argues and on which sections, and lists open questions. It also sets out what could go wrong: adverse admissions, inconsistent prior positions, and concerns about coordinating comments with trade associations. It ends with questions for the attorney. Should the company file at all? Should it file jointly through a trade group? Are there positions it should not take?